A data analyst is asked which model produced most of last quarter's commits in Claude Code. She tries to group `claude_code.commit.count` by model and gets nowhere, then joins it to token data and finds commits credited to a model the developers rarely chose.

A per-model view of commits from Claude Code's OpenTelemetry metrics can only be approximate, because a single session can span several models. The way to estimate it is to join the commit metric with the token metric (`claude_code.token.usage`) or the cost metric (`claude_code.cost.usage`) on `session.id`; both of those carry a `model` attribute.

Before joining, she should keep only the token or cost rows where `query_source` is `"main"`. Without that filter, auxiliary requests and subagent requests in the same session pull commits toward a model that didn't make them, which explains her surprising result. Even after filtering, the chart should be labelled an estimate.